**Keeping owners' code apart without wiping the runner's disk**

Runners in Claude Code self-hosted environments (Team and Enterprise public beta) keep one owner's checked-out code away from another's by exiting, so they don't need to delete disk state. A runner locks to the owner of its first session, and by default it exits the moment its active sessions end. Kubernetes or another orchestrator can then bring it back on a fresh disk to serve any owner. To have it linger and poll the same owner's queue for some seconds first, set a positive `--drain-grace-sec`, whose default is `0`.